A solo trademark attorney runs a renewal report, sees nothing due soon, and is tempted to close the laptop for the month. The portfolio skill in Anthropic's claude-for-legal ip-legal plugin warns against that. Its deadline rules reflect publicly available requirements as of the skill's build date, and office requirements, grace periods, fee structures and maintenance schedules change. Computed deadlines are therefore reference only, and the skill tells Claude to close every output with a line directing verification before filing or paying. The places to check include USPTO TSDR / Patent Center, WIPO Madrid Monitor / Patentscope, EUIPO eSearch, UKIPO online records, or the relevant national registry. In the skill's words, "A docketed-but-wrong deadline is worse than an undocketed one: it creates false confidence." It adds that "No deadline soon" outputs especially deserve a second look.